**Archive Federation Rule: effect on tokens**

Archive Federation Rule, the Claude API endpoint at `POST /v1/organizations/federation_rules/{federation_rule_id}/archive`, affects new tokens and existing tokens differently. A federation rule mints OAuth access tokens for an external OIDC identity through token exchange, and archiving stops token exchange through that rule immediately. Tokens that were minted before the archive are the exception to the cutoff: they remain valid until they expire. Archiving therefore ends the issuing of new tokens through the rule without ending the life of those already handed out.